`param.SetJSON` (Anthropic Go SDK v1.20.0 or later) is used alone when the value being rebuilt from raw JSON is itself a union, such as a single `MessageParam` or `ToolUnionParam`. The usual first step for parameter structs, calling `UnmarshalJSON`, is skipped. If `UnmarshalJSON` fills one of the union's variants, the SDK sends that variant to the Claude API instead of the raw JSON. With the stored bytes in `b`:

```go
var tool anthropic.ToolUnionParam
param.SetJSON(b, &tool)
```